The `block_binding` field belongs to preserved thinking on the Claude Messages API, and it is rejected when thinking is off. Sending it in a request that turns off thinking, whether through `"disabled"` or through Claude Sonnet 5.5's `"between_tools"`, returns a 400 error. Code that builds both thinking and no-thinking requests should leave `block_binding` out of the no-thinking ones.